Dmitri supports developers at a logistics firm that runs Claude Code, Anthropic's agentic coding tool, through Amazon Bedrock. Three tickets are waiting. One colleague can't remember the command for options and keeps guessing at the word "settings". Another wants the suggested prompts turned off. A third asks whether the base URL they set for Bedrock is honored when tokens are counted.

Claude Code 2.0.71 answers all three. It added `/settings` as an alias for the `/config` command, so either name works:

```
/settings
/config
```

The release also added a toggle in `/config` that enables or disables prompt suggestions. For Bedrock, the environment variable `ANTHROPIC_BEDROCK_BASE_URL` became respected for token counting and for inference profile listing. Dmitri can tell the third colleague that, as of 2.0.71, the variable applies to both operations.